**Q: I've been passing my skill ID right after the context to every method on `client.Skills.Versions` in Go. It fits `New` and `List`, so it's the same for fetching or deleting one version, right?**

It isn't. In the Anthropic Go SDK (anthropic-sdk-go), `client.Skills.Versions.Get` and `client.Skills.Versions.Delete` take the version as their positional string argument, not the skill ID. Both values are strings, so the compiler won't catch the mix-up. `Get` sends GET /v1/skills/{skill_id}/versions/{version} and returns `*anthropic.SkillVersion`. `Delete` sends DELETE to the same path and returns `*anthropic.DeletedSkillVersion`. Each one also returns an error and has its own params type.

```go
// client is your SDK client, version is a string
// getParams is an anthropic.SkillVersionGetParams
found, err := client.Skills.Versions.Get(ctx, version, getParams)

// deleteParams is an anthropic.SkillVersionDeleteParams
deleted, err := client.Skills.Versions.Delete(ctx, version, deleteParams)
```